**Markup that guides the model but is never parsed**

When the Anthropic Python SDK compacts a long conversation through `compaction_control`, it asks the model for a summary that will stand in for the cleared history. That summary comes wrapped in a pair of tags. A developer might expect them to be parsed, but they are not, since they exist to help steer the model. The tags in question are `<summary></summary>`, as described in the Claude Cookbook's compaction recipe of November 24, 2025, which requires SDK version 0.74.1 or later.